A nightly script clones a repository into a brand-new folder and runs Claude Code there with `-p`. Wen, who maintains the script, notices that the team's plugin catalog never appears in these runs, although it is declared in the repository's `.claude/settings.json`. Nothing in the output mentions a problem.

The cause is workspace trust. The `extraKnownMarketplaces` setting, which registers plugin marketplaces, can go in any Claude Code settings file: user, project, local or managed. Entries in a repository's `.claude/settings.json` or `.claude/settings.local.json`, however, are honored only after you accept the workspace trust dialog for that folder. In a folder that hasn't been trusted, including a `-p` run there, Claude Code ignores them without a message.

Wen can accept the dialog for that folder, or declare the marketplace outside the repository, in `~/.claude/settings.json` or in managed settings.